The "Token + Scope Playbook (Invalid Access Token / Missing Scopes)" is a troubleshooting file in the rest-api skill of the partner-built Zoom plugin, which lives in Anthropic's knowledge-work-plugins repository on GitHub. Its path is `partner-built/zoom-plugin/skills/rest-api/troubleshooting/token-scope-playbook.md`. The playbook covers what it calls the most common REST API forum failures for Zoom: `401` and `403` responses, and the messages "Invalid access token", "does not contain scopes" and "Access token is expired".